A language-learning app retired two outside tools, and its developer is writing a Python script to remove the logins that let Claude call them from Slack. One login shows `read_only` as `true`; the other shows `false`.

Both are credentials in a Claude Tag Bundle, which holds credentials for outside services, but they are removed in different places. The Claude Tag API (beta, Claude Enterprise organizations only) can't delete a read-only credential, such as one of a type that it can't add, so that one is deleted in claude.ai. The other is deleted by its ID, using an Enterprise Admin API key with `write:claude_tag`:

```python
client = anthropic.Anthropic()

deleted = client.beta.organization.claude_tag.bundles.credentials.delete(
    "apc_01SvpyRQK3nN6eH9uhRA7n1q",
    bundle_id="capp_011CZkZjLP1cWxj5EtMmdgbq",
)
```

Claude's access ends within about a minute. Deletion can't be undone, and the secret keeps working at the service.